**Q: Every request in my pipeline is a different one-off document that we never send again. Will turning on caching still trim the Claude bill?**

Not for that content. Prompt caching on the Claude API, enabled for example with `cache_control={"type": "ephemeral"}` in the Python SDK, saves money only when context is repeated. The first request that carries a piece of context gets no discount. On later requests only the cached portion is cheaper, and the cache-read price depends on the model, so no single percentage holds everywhere.

A document sent once never reaches that second request. Caching pays off when many calls share the same material, such as one large document in `system` that users ask several questions about.